**How large must a difference be before a cost search believes it?**

An eval-driven cost-reduction search tries to make a Claude-powered app cheaper at equal or better quality. It runs in rounds, and each round compares a candidate configuration against the current one on an eval. Before round 1, the search needs a noise bar: a number that answers "how big must a delta be to be believed?" That number comes from repeat runs of the unchanged configuration.

Those baseline repeats do a second job. A cost search includes a model×effort walk, a comparison of combinations of model and effort setting, and the walk begins with a round-0 diagnostic. The transcripts of the baseline repeats already hold what that diagnostic reads: the output-token share and the number of turns per task. Read both while measuring the noise bar.

Repeat runs of the eval are enough when the thing being tuned is a fixed prompt. Some searches tune an artifact that is itself generated stochastically, such as a built index or a wiki. In that case the build has its own variance. Measure it with a no-change rebuild control, which means rebuilding the artifact with nothing edited, before judging any edit.

The data split needs equal care. Whichever split supplies the score that picks each round's winner is a selection set, and labelling it "test" does not make it a holdout. Pre-register confirm runs to produce the headline number, and expect the result to shrink between train and holdout.